**Q: Does any TELUS AI tool have a privacy certification?**

Yes. According to Anthropic's customer story about TELUS, the company's GenAI Customer Support tool became the world's first to achieve ISO 31700-1 Privacy by Design certification. The tool is powered by Fuel iX, the proprietary generative AI platform that TELUS built to give access to a choice of AI models, including Anthropic's Claude.

The claim attaches to the GenAI Customer Support tool specifically, with Fuel iX named as the platform behind it. Anthropic's story says the certification reflects TELUS's commitment to building AI solutions that prioritize data protection and user trust from the ground up.